**A plugin's `reach` and `content_scan` cover the served version**

`reach` and `content_scan` on a plugin object in the Claude Enterprise Plugins API describe the version that members are served. They say nothing about a newer version that is not served. When `latest_version_id` differs from `served_version_id`, list the plugin's versions with `GET /v1/organizations/plugins/{plugin_id}/versions` to check the newer one. `reach` has a further limit: it is a stored value, and for an older version it can understate how far that version reaches.